**Q: Are there accounts or organizations that mgdb turns away? I'm an admin deciding whether to add it.**

Several are excluded. The mgdb metagenomic database plugin for Claude doesn't accept sign-ins from Claude Console accounts, K-12 schools or Claude for Teachers accounts. It also refuses organizations that have any of the following:

- the HIPAA-ready configuration
- zero data retention
- customer-managed encryption keys
- Access Transparency
- IP allowlisting
- other special data-handling terms

Admins of these organizations shouldn't add mgdb. Outside those groups, users sign in with a Claude account on a Free, Pro, Max, Ultra, Team or Enterprise plan.